**Test connection with the Vertex AI provider**

**Test connection** is a button in the in-app configuration window of Claude Desktop on 3P. With the **Vertex AI** provider (Google Cloud's Agent Platform) selected, its behavior depends on **Credential kind**. For **Cloud vendor profile**, it sends a short test request to a model from the **Model list** through the app's Claude Code runtime. For every other credential kind, no test request goes to Google Cloud. The result then names the error if a credential helper fails, and otherwise states that the app doesn't test this credential kind. Earlier releases send no test request for any kind.